Both form-filling paths in the research-agent pdf skill (anthropics/claude-agent-sdk-demos), the one for PDFs with fillable fields and the one for PDFs without them, require Claude to look at the pages as images. One PNG per page is produced for this purpose from an input PDF and an output directory. FORMS.md says to run the conversion from its own directory, using this script:

```
python scripts/convert_pdf_to_images.py <file.pdf> <output_directory>
```